**Two arguments in, two loops out: the structure of the Go streaming tool runner (beta)**

The streaming tool runner in the Claude API's Go SDK is a beta helper that streams responses and runs tool calls. Its use divides into construction, iteration and retrieval.

**Construction**

```go
runner := client.Beta.Messages.NewToolRunnerStreaming(tools, anthropic.BetaToolRunnerParams{BetaMessageNewParams: params, MaxIterations: 5})
```

The constructor accepts exactly two things. First comes `tools`, a slice of type `[]anthropic.BetaTool`. Second comes an `anthropic.BetaToolRunnerParams`, a wrapper whose `BetaMessageNewParams` field carries the request and which also accepts `MaxIterations`, set to 5 here. The request `params` is of the beta type `BetaMessageNewParams`. The non-beta `anthropic.MessageNewParams` belongs to plain streaming through `client.Messages.NewStreaming`, which sits outside the `Beta` namespace.

**Iteration**

```go
for events, err := range runner.AllStreaming(ctx) {
    if err != nil { log.Fatal(err) }
    for event, err := range events {
        if err != nil { log.Fatal(err) }
        fmt.Print(event.Delta.Text)
    }
}
```

The context is passed at this stage, to `AllStreaming`. The outer `range` yields a sequence of events together with an error, and the inner `range` walks that sequence, yielding one event and an error at a time. Each level tests its own `err` before going on.

**Retrieval**

```go
message := runner.LastMessage()
```

This line follows the loops. A plain stream would require a `message.Accumulate` call for every event to arrive at a finished message. The runner has already assembled its messages, so the last one is available from a single method call.